A UX researcher at an insurance comparison site has a backlog of recorded visits from people who abandoned the quote form. Watching them one at a time would take days, and she needs the common reasons by Friday.

According to Fullstory's listing for its Claude connector, sessions load into Claude as compact structured data. Because of that format, Claude can read dozens of replays in 1 run and surface why users gave up. The listing calls this capability reviewing sessions at scale. The researcher adds Fullstory to Claude and asks it to go through the sessions of people who left the quote form and report why they stopped. The answer links to Fullstory, so she can open individual replays to confirm the patterns before presenting them.